Claude Sonnet 5.6 and Claude Haiku 5.5 both rank ahead of Claude Mythos 5.2 on speed and cost. Sonnet 5.6 is rated Fast, priced at $2 / $10 per million input / output tokens, with an October 2026 knowledge cutoff. Haiku 5.5 is rated Fastest, starts from $0.10 / $0.50, and has a June 2026 cutoff. Mythos 5.2 is rated Moderate at $8 / $40. The ratings compare models within the current lineup; real latency varies with prompt length, output length and thinking effort.